Reviewing and publishing changes to a Framer website can be done by hand or handed to an agent. A user may open Framer's visual editor to check and refine the result, or continue iterating with the agent. Once ready, that user either publishes personally or asks the agent to do it. This workflow belongs to the Framer plugin in the Claude marketplace.